**Q: New to hooks here. When the working directory changes, do I have to remember the previous one myself, or does the TypeScript Agent SDK hand it to me?**

The SDK gives you both. A hook for the `CwdChanged` event (cwd stands for current working directory) receives a `CwdChangedHookInput`, which extends `BaseHookInput` with `hook_event_name: "CwdChanged"` and two required strings, `old_cwd` and `new_cwd`. You can log the move or compare the two values without storing state between calls. The field names use snake_case, so `oldCwd` won't compile.

```typescript
function logCwd(input: CwdChangedHookInput) {
  console.log(`${input.old_cwd} -> ${input.new_cwd}`);
}
```